The Lex writing platform offers customizable prompts and style and brevity checks, both listed in Anthropic's case study among the ways Lex uses Claude. Users can create and share saved prompts for consistent feedback across teams or projects. In the style and brevity checks, Claude helps refine prose by suggesting ways to streamline text and adhere to style guidelines.